A 90-character title for a phase of a workflow run is cut down to 64 characters, and a 400-character description is cut down to 256. The same 64-character cut applies to the run's own name. A dashboard that shows progress for a Claude Managed Agents (beta) session may therefore display shortened text. This is the server's truncation of run names, phase names and descriptions in dynamic workflows, and no client option changes it.